Ambient RNA correction is a step that removes contamination from lysed cells in single-cell RNA-seq data. The scverse quality control guidelines of the single-cell-rna-qc skill, part of Anthropic's bio-research plugin, recommend it when droplet-based data has high background RNA. They name three tools for the job: SoupX, CellBender and DecontX. The skill's own workflow does not perform this correction and lists it among advanced considerations.